**Troubleshooting: auto mode in Claude Code warns about a billed classifier**

*Symptom.* While auto mode is on, Claude Code shows a warning that it has fallen back to a billed classifier.

*Background.* Auto mode relies on a classifier, and that classifier can run on the server. Claude Code 2.1.278 (September 19, 2026) made the server-side classifier the default for Claude API and Enterprise users, and on Bedrock, Vertex, Foundry and gateways. The server-side classifier does not charge for classifier overhead. The same release added the warning for sessions that fall back to a billed classifier.

*Step 1: confirm the version.* Run `claude --version`. The new default and the status row below arrived in 2.1.278.

*Step 2: see where the classifier runs.* Type `/status` and find the `Auto mode server` row. It shows whether this session's auto mode classifier runs on the server.

*Step 3: look for an opt-out.* On Bedrock, Vertex, Foundry and gateways, 2.1.278 let users leave the server-side default with an environment variable:

```bash
export CLAUDE_CODE_AUTO_MODE_SERVER=0
```

If you are on one of those platforms and want the default, remove this line from the environment that launches Claude Code.

*Step 4: watch what the session costs.* Users of the VS Code extension have a place to check. Version 2.1.277 (September 18, 2026) added the session's cost and token usage to the Account & usage dialog and to the session manager. Those figures appear where plan limits do not apply: Vertex, Bedrock, Foundry and API key use.